A file that one Claude Managed Agents (beta) session writes to disk will not appear in the next session, even when both were created from one configuration. Filesystem state is never shared between sessions, because each runs in a sandbox instance of its own. What carries over is the configuration itself, called the environment. It can be referenced by many sessions and continues to exist until it is archived or deleted.